A developer at a publishing house has a manuscript-checking agent that reads chapters from one folder on his laptop and a style guide from another. With the Claude Agent SDK, he simply pointed the agent at those directories. Now he is moving to Claude Managed Agents (beta) and wonders where the folder paths go.

In the Agent SDK, `cwd` and `add_dirs` (named `additionalDirectories` in TypeScript) refer to local paths, which works because the SDK runs in a process he operates. Managed Agents runs in Anthropic's infrastructure, and its built-in tools work in a session sandbox against `/workspace`.

The replacement for those path options is to upload or mount files as session resources. He uploads the chapters and the style guide through the Files API and mounts them as `resources` (`Resources` in C# and Go) on the session.